A data scientist is deep into a long refactoring session in Claude Code when her gateway operator mentions a `400` in the logs saying a block is `bound to a different conversation`. Her requests got smaller afterwards, and she worries that thinking has been switched off for the session.

Thinking is still on. The error is one form of a rejected thinking signature: the upstream provider behind the LLM gateway refused a thinking block carried over from an earlier turn. When the upstream rejects a thinking signature, Claude Code removes earlier thinking blocks from the request, retries, and keeps them out of every later request. New responses still include thinking. She has nothing to change. The operator should forward the upstream's error body unmodified so that Claude Code recognizes the rejection, and should check whether the gateway rewrites `system`, `tools` or earlier `messages` content, which can cause it.